Before granting Claude API access to a whole SPIFFE path through Workload Identity Federation, ask whether all workloads registered beneath it should share one Anthropic service account. If they should, a trailing wildcard like `spiffe://prod.example.com/ns/inference/*` is acceptable. If any should not, keep the match as narrow as the workload permits, for instance its full SPIFFE ID. Either value goes in the federation rule's `subject_prefix` field.